**A label on an open MCP App that isn't an error**

During testing, a developer may open an MCP App in Claude and notice a label on the connector, whether the app is in full screen, the side panel, or the conversation. It isn't a report of a server fault, and users who install from a directory listing aren't shown it. The label reflects only that Anthropic hasn't verified this custom connector (one added by URL), and it reads **Unverified**.